“This subscription couldn’t be linked” is one of the messages that Claude Platform's Verification Portal can display for an Azure subscription whose access it has already verified. Since access passed, the setup in Azure stays as it is. The action to take is to contact your account team and include the subscription ID.